Users are the audience for the public documentation of the `anthropic` Python package, which settles two things about its content: the package goes by the name "Anthropic SDK for Python", and internal layout is not described. A change to the API also brings an obligation to keep three kinds of text correct, namely the docstrings, `helpers.md` and `tools.md`. Contributors find these expectations under "Keep docs accurate" in the `CLAUDE.md` file of anthropics/anthropic-sdk-python.